**Q: Exported an env var, plugin can't see it during `claude plugin eval`. Bug?**

That's intended. Claude Code withholds most of your shell environment from a plugin eval run. Only an allowlist of variables and those named `EVAL_*` get through. The allowlist covers basics such as `PATH` and locale, proxy and certificate settings, the variables that select and authenticate your model provider, and most `ANTHROPIC_*` and `CLAUDE_CODE_*` configuration. To hand the plugin anything else, such as a toolchain setting, export it under a name that starts with `EVAL_`. A case can also set variables in the `env` field of its `prompt.md` frontmatter, where keys must match `EVAL_[A-Z0-9_]*` and any other key fails the run.